Monday morning brings a backlog for a customer success manager at a logistics startup. He wants to keep up with the waiting requests, and he would like what Claude tells him to relate to what customers actually wrote. His company tracks these requests in Pylon, a customer support platform.

The Pylon listing in the Claude Marketplace speaks to both wishes. It says that the integration lets a user "Stay on top of your support queue while connecting Claude's insights to real customer conversations." That is the listing's own claim about its benefit. Among the tools that it names are search_issues, get_issue, and get_issue_messages. The manager can add the Pylon integration from its marketplace page on claude.com with the "Add to Claude" link.